**What the person clicking "Allow" actually reads**

Kofi's support team approves scripts before an agent runs them in a browser. His prompt prints the script as raw text, and a colleague points out that invisible characters could hide part of it.

For the Anthropic Python SDK's browser toolset, the `confirm` callback should show the approver the member (the browser action), the page and the input, with every invisible character escaped, in `tab_url` too. The model may be relaying page content, and what the approver reads must be what runs. `json.dumps` escapes every non-ASCII and control character.

```py
import json
from anthropic.tools.browser import BetaConfirmContext

def confirm(context: BetaConfirmContext) -> bool:
    if context.member not in {"javascript_exec", "file_upload"}:
        return True
    page = json.dumps(context.tab_url) if context.tab_url else "an unknown page"
    return ask_user(f"Allow {context.member} on {page}?\n{json.dumps(context.input.to_dict(), indent=2)}")
```

`ask_user` is Kofi's own way of asking a person. Other members get `True` and proceed.